At a payments company, nothing reaches the published docs until a colleague has looked it over. A technical writer there has two edits ready: a correction to an existing setup page and a brand-new troubleshooting page. She would like to send both for review without clicking through GitBook herself.

The GitBook plugin in the Claude Marketplace includes a skill named cr-create for this. It drives an end-to-end GitBook docs review flow from the agent, working through the GitBook MCP server. The listing says the skill creates a change request, pushes content, and requests reviewers. Pushing content covers both of her cases, since the skill can update an existing page and create a new page.

cr-create is the authoring side. Its companion in the same plugin, cr-review, is the reviewer's side of those operations.